**Typing during a tap-mode recording in Claude Code**

Typing into the Claude Code prompt while a tap-started voice recording is running alters the prompt's text, and that ends the recording. Before another dictation can begin, the prompt has to be either sent or cleared. Claude Code reports this cause, whether it came from typing or from another change to the text, with the footer message `dictation stopped: the prompt changed`.